# Glossary of terms for handling Claude API tool calls

**`tool_use` block.** A content block in which Claude asks for a client tool, meaning a tool your code runs. Its `name` picks the tool, and its `input` is the object to pass in, shaped by that tool's `input_schema`.

**`id` and `tool_use_id`.** The pair that links a call to its answer. Each `tool_use` block carries a unique `id`, for instance `toolu_01A09q90qw90lq917835lq9`, and the `tool_result` block that answers it copies the value into `tool_use_id`.

**Tool runner.** The SDK feature that executes tool calls and sends results back for you. Hand-written parsing and result building are for cases that need custom control over execution.

**Member tool.** One tool within the computer use or browser use toolset, such as `screenshot` or `navigate`.

**`toolset_name`.** An extra field on a member tool's `tool_use` block, set to `"computer"` or `"browser"`. Route these calls by looking at `toolset_name` and `name` together. The answering `tool_result` has to echo the same value, and the API rejects a member result that leaves it out.

**`browser_state` block.** A content block specific to browser use results. An ordinary browser use result may add one of these beside its `text` and `image` blocks. For the tab-management members, it is the only block returned.

**`status`.** An optional `tool_result` field for async calls to slow custom tools. It lets you answer the call while the tool is still working and deliver the outcome in a later `tool_result` block. The first result for that call must still sit directly after the assistant message that made the call; follow-up blocks belong in later messages.